How does a developer know that Anthropic let the connection in? At a commercial laundry service, the developer of an order-lookup server has been watching the corporate proxy's access log for outbound requests and treating any traffic as success.

An MCP tunnel in Claude Enterprise gives a direct answer. After the forward proxy is set up, search the log of the tunnel client, the part of the tunnel stack that authenticates with the tunnel's connect token, for `relay authenticated`. That text shows that Anthropic accepted the connect token. On Docker Compose, run this in the deployment directory:

```bash
docker compose logs tunnel-client | grep -E "relay authenticated|at capacity"
```

On Helm, the same text appears in the `tunnel-client` container's log. The line doesn't prove which path was used: a client without the forward proxy's address connects directly and passes too. The tunnel client's `doctor` command shows the path.